**One agent id for the whole workshop**

The agent that runs the desk in Anthropic's Research Desk workshop keeps a single id from start to finish, gaining upgrades as the acts go on. It begins as only a system prompt, taken from `prompts/head_hello_system.md`. Alongside this head-of-research Agent comes an Environment, meaning a managed cloud container template whose networking reaches only SEC and package hosts and which has `edgartools` preinstalled. Both appear in the 15-minute first act, "Say hello", when the participant opens the Setup tab and clicks "Create your agent".